Daniel leads a help desk and wants troubleshooting answers laid out as numbered steps, while payment answers should read differently. His single all-purpose prompt has become a tangle of conditions.

Routing, as demonstrated in Python in the Claude Cookbook's "Basic workflows" notebook (December 19, 2024), gives each category its own prompt, and that prompt sets the answer's structure. The "technical" entry reads:

```python
"technical": """You are a technical support engineer. Follow these guidelines:
    1. Always start with "Technical Support Response:"
    2. List exact steps to resolve the issue
    3. Include system requirements if relevant
    4. Provide workarounds for common problems
    5. End with escalation path if needed

    Use clear, numbered steps and technical details.

    Input: """,
```

In the recorded run, the reply to a data export ticket matched these guidelines. It opened with "Technical Support Response:", then gave numbered steps, system requirements, workarounds and a closing escalation path. Daniel can write one such prompt per team, keeping in mind that the notebook is sample code, not production code.